Stepping backward through Workspace members in the Claude API means requesting the page that sits directly ahead of a known object. The caller passes that object's ID as a string in the query, where it works as the pagination cursor. For the beta List Workspace Members endpoint at `GET /v1/organizations/workspaces/{workspace_id}/members`, the optional parameter that does this is `before_id`; the `first_id` of a response can supply its value.